**Why a tunnel pod may fail to reconnect during manual rotation**

A node drain, an eviction or an out-of-memory kill can restart an MCP tunnel pod at a bad moment: after its token has been invalidated, but before the new token is in the Kubernetes Secret and rolled out. Such a pod cannot reconnect. On Helm-deployed Claude Platform MCP tunnels, in research preview, teams with strict availability needs avoid this by choosing programmatic access (Workload Identity Federation), so the Anthropic chart rotates the token atomically. Others should refresh the Secret without delay, since the old token stops working the moment someone clicks **Rotate token** in the Claude Console.